**Does a subagent remember its earlier task?**

A coordinator in a Claude Managed Agents (beta) multiagent session asks a subagent to summarize a long design document. Later it notices that the summary skipped the migration plan. It can message the same subagent again, and that subagent answers with its previous turns intact, including the original assignment and the work it did. The follow-up is possible because each agent's thread, its private event stream and conversation history, is persistent.